**`skills/list` request and result shape**

`skills/list`, from the Model Context Protocol (MCP) Skills Extension proposal SEP-2640 (created 2026-04-23, Final, preserved as a historical record), is called with a JSON-RPC 2.0 message:

```json
{
  "jsonrpc": "2.0",
  "id": 4,
  "method": "skills/list",
  "params": {}
}
```

In the proposal's example, the response's `result` object has the shape `{"resultType": "complete", "skills": [...]}`. The `skills` field is required and holds an array of skill entries, each describing a skill, which is a directory of agent instructions containing a `SKILL.md`.